**Q: We changed some tags this morning, yet the local session list still shows the old ones, and a few sessions have no tags at all. Is `tags` meant to be a full history?**

No, it describes a single call. On a Claude Compliance API local session, `tags` holds the tags that the session's latest retained inference call was sent with, as a map from each tag key's text to its value's text. A tag change therefore shows only after the session's next call.

An empty map has two possible causes. Either that latest call had no tags, as with a call made in a project, or the organization's tags aren't served.